A comic-book shop's cataloging tool, written in Java, has a generic helper that assumes every SDK object can be turned back into a builder and copied. It works on the request params and breaks on the model value and on a content block.

In the Anthropic Java SDK, most request and response classes have a builder and `toBuilder()`, but two kinds have neither. A union, which holds one of several alternatives, is created through one of its static methods, such as `ContentBlockParam.ofText()`. An enum-like class such as `Model` supplies constants, and its `of()` method covers a value that has no constant.

```java
import com.anthropic.models.messages.Model;

Model known = Model.CLAUDE_OPUS_5_6;
Model other = Model.of(modelName); // a value without a constant
```

The helper should apply `toBuilder()` only to classes that have it, like `MessageCreateParams`, and create unions and enum-like values with these static methods and constants.